**Design note: where customer data sits on a Claude API user profile**

Our platform mirrors each customer as a user profile (beta `BetaUserProfile`, created with `POST /v1/user_profiles`). This note fixes which returned field our sync reads for each column.

| Our column | Profile field | Form |
|---|---|---|
| Customer key | `external_user_details.reference_id` | our own reference |
| Account state | `external_user_details.account_status` | `active`, `suspended`, `blocked` |
| Kind | `external_user_details.entity_type` | `individual`, `business`, `non_profit`, `government` |
| Country | `external_user_details.country` | ISO 3166-1 alpha-2 |
| Signup time | `external_user_details.onboarded_at` | RFC 3339, UTC |
| Hashes | `email_hash`, `name_hash` in the same object | computed by us |

**Display name.** `name` carries the real-world name of the company or individual. For a profile whose `access_type` is `passthrough`, meaning a company we resell Claude access to, it is that company's name. The column is nullable because `name` is `null` until we supply one.

**Extra labels.** Anything else goes in `metadata`, which is arbitrary key-value data limited to 16 pairs, 64 characters per key and 512 per value.

**Legacy callers.** Requests under `user-profiles-2026-03-24` or `user-profiles-2026-08-18` get no `external_user_details`. The reader falls back to the top-level `external_id` for the customer key under either header, and to `external_user_onboarded_at` for the signup time under `user-profiles-2026-08-18` only.

**Attestations.** `policy_attestations` maps an attestation key such as `efs_edc_20261119` to a value that records how the platform established it. The reader accepts three types: `list`, which carries an `eligibility_list_id`; `policy`; and `unspecified`, for an attestation recorded with no method stated. The sync sends the `platform-efs-attestation-2026-11-05` beta header when it reads this map, and never treats a `{}` received without that header as proof that the profile has none.